An aquarium's engineering lead is drawing up a weekend on-call rota for the agent that answers visitor questions from the ticketing system. One checklist item reads "fix the link to our tool server in the web dashboard," and three of the four people on the rota hold developer access.

Only one of them could carry out that item. In the Claude Console, managing MCP tunnels requires the admin organization role. An organization role is the role a member holds across the whole organization on Claude Platform. Members with the organization developer role can open the Console's **MCP tunnels** list and view the current workspace's tunnels, but they cannot change them. The lead rewrites the checklist accordingly: the on-call developer inspects the tunnel in the Console and reports what is there, and any change in the Console goes to an organization admin.